Deploying a Claude Enterprise MCP tunnel release by digest, or copying it to a private registry for use there, is the next move only after the chart and both images have cleared the cosign check. If any of them didn't, the release must not be deployed. The signal is in the script's output: exactly three lines means go ahead and fewer means stop, counting the lines that begin with `Verified`.